**Q: I've worked with Zoom's Video SDK for Web before. `renderVideo()` is still the call to use for displaying video, isn't it?**

Not anymore: `renderVideo()` is deprecated, and `attachVideo()` should be used instead, according to the Video SDK Web reference in the partner-built Zoom plugin. `attachVideo()` takes a user ID and a quality, and it returns a VideoPlayer element. Your application then appends that element to its own container in the DOM with `appendChild`. To show your own camera, call `startVideo()` first.

```javascript
import { VideoQuality } from '@zoom/videosdk';

const stream = client.getMediaStream();

await stream.startVideo();

const videoElement = await stream.attachVideo(userId, VideoQuality.Video_360P);

document.getElementById('video-container').appendChild(videoElement);
```

Remember that `client.getMediaStream()` works only after `client.join()`.